**Q: Doesn't putting a template in an Agent Skill lock Claude into that exact layout?**

Only if you word it as a strict requirement. When adapting the output is useful, present the template as flexible guidance. Introduce it as a default that Claude should apply with judgment, fill the sections with open-ended placeholders, and add a line permitting sections to be adjusted for the type of analysis at hand. Keep the firm "ALWAYS" style of wording for cases like data formats.

````markdown
Here is a sensible default format, but use your best judgment based on the analysis:

```markdown
# [Analysis Title]

## Executive summary
[Overview]

## Key findings
[Adapt sections based on what you discover]

## Recommendations
[Tailor to the specific context]
```

Adjust sections as needed for the specific analysis type.
````